**Q: My understanding is that I should always write `enabled` explicitly in the Slack workspace resource rather than leave it off. Is that actually necessary?**

Yes, the Anthropic Terraform provider's documentation says to set `enabled` to the value you want. On `anthropic_beta_claude_tag_slack_workspace`, `enabled` controls whether Claude is on, and leaving it out of `settings` clears the stored value so that it is inherited. Clearing it can change behavior in either direction: it can turn Claude on in a Slack workspace where it was off, or off in a workspace where it was on.

To keep Claude off, state it:

```terraform
settings = {
  enabled = false
}
```

Use `enabled = true` in the same place when Claude should be on in the workspace.